The team behind an invoice-coding service on the Claude API already has a test set that scores whether each invoice got the right category. A developer wants to leave the speed problem running over lunch with a modest sum to spend.

That test set is an eval, a check on output quality, and it determines what an unattended `/claude-api latency-optimize` run does. With an eval in the project, the run performs a measured search over latency changes, cut down to fit the budget he names. The eval shows whether quality held, and the timing shows whether the wait fell.

Budget size sets how much the results can say. A small budget buys directions with rough sizes, and the workflow tells him so. Where a measured difference falls inside the noise, the result is "can't tell".